**Q: A colleague told me that with the Zoom Meeting SDK for Windows you have to start some kind of recording before you can subscribe to raw video. Is that true?**

Your colleague is right. According to the Zoom plugin's zoom-meeting-sdk-windows skill, raw recording must be started first, before any raw video subscription. You get an `IMeetingRecordingController*` from the meeting service (the `IMeetingService*` used to join), confirm that `CanStartRawRecording()` returns `SDKERR_SUCCESS`, and then call `StartRawRecording()`.

```cpp
IMeetingRecordingController* recordCtrl =
    meetingService->GetMeetingRecordingController();

SDKError canStart = recordCtrl->CanStartRawRecording();
if (canStart != SDKERR_SUCCESS) {
    std::cout << "Cannot start recording: " << canStart << std::endl;
    return false;
}

recordCtrl->StartRawRecording();

// Wait for recording to initialize
std::this_thread::sleep_for(std::chrono::milliseconds(500));
```

After starting, the skill's example waits 500 milliseconds so that recording can initialize. Only then does it create a renderer and subscribe to a participant's video.